Priya, an engineer at a homeware retailer, is building a shopping assistant on Claude and wonders whether to write fresh ranking logic for it. Anthropic's "A guide to the anatomy of effective commerce agents" (Ali Shazal and Matthew Koen, September 2, 2026) advises against that. Her company already runs search and ranking, a cart, a preferences and profile store, inventory, promotion and campaign engines, and sales analytics. Each encodes logic tuned over years and sees signals the model never will, so the agent's tools should call those systems rather than reimplement them.

The tool boundary marks where their logic ends and the model's judgment takes over. When Priya's agent calls `search_products`, the results should arrive already ranked. The agent then decides which results serve the shopper's goal, how many to show, and how to present them.